Some values in a Claude Code `.mcp.json` MCP server entry should always come from the environment, while others need a fallback for machines where the variable is unset. For the first case, write the name inside a dollar sign and braces, as in `${API_KEY}`. For the second, add `:-` and the fallback after the name, as in `${API_BASE_URL:-https://api.example.com}`; the fallback applies only if the variable is unset, not if it is empty, and it is ignored on protected credentials such as `ANTHROPIC_API_KEY` in a remote `url` or `headers`. The general patterns are `${VAR}` and `${VAR:-default}`.